**Pull request discussion: two fixes for one inlined product manual**

*Description.* Our Claude API support assistant pastes the full product manual into every prompt. This PR updates the cost plan with two proposals, caching the manual and removing it from the prompt, and lists their combined savings.

*Reviewer.* The combined line has to go. Both proposals claim the same input tokens. Once the manual is deleted there is nothing left to cache, so the two savings ceilings (the most each change could save) are mutually exclusive, and adding them counts the manual's spend twice.

*Author.* How should each one be sized?

*Reviewer.* Separately, at first. Removal is an input-hygiene lever. Its ceiling is the share of input spend going to reference material, tool schemas or oversized media that we could remove or defer, and the manual is reference material. Caching covers the would-be prefix, meaning input that is shared and byte-stable across requests, re-billed at the cache-read rate. That rate is a fraction of base input and differs by Claude model, so take it from the Pricing page for our model. Call the manual's spend D and that fraction r. Removal saves up to D. Caching the manual saves up to about D × (1 − r), before cache-write costs. Together they still can't save more than D.

*Author.* So I drop one?

*Reviewer.* Keep both and reconcile them in three steps. Compute each ceiling unconditionally, as though no other lever existed. Rank the levers. Then work down the ranking and deflate each ceiling by what it shares with the levers above it. The lower-ranked of these two loses the overlapping manual spend and keeps only what it saves beyond that. A plan built this way can't total more than the bill.